Moving an integration from `Converse` or `InvokeModel` to the Messages API on Amazon Bedrock also means moving between endpoints. The first two APIs live on `bedrock-runtime`, under the name Claude on Amazon Bedrock. Messages API requests go to a different endpoint, one that runs on AWS-managed infrastructure and serves Claude at `/anthropic/v1/messages`. That endpoint is `bedrock-mantle`, and the offering is named Claude in Amazon Bedrock.